**Q: Reviewing a pull request that adds Claude's Message Batches API to our Rust service. I don't know this part of the SDK. Is there a common type mistake to look for?**

Look at the type used for each request's parameters. The easy mistake in the Anthropic Rust SDK is to use `MessageCreateParams`. A request inside a Message Batch takes `BatchCreateRequestParams` instead, and it is imported from the `anthropic::types::messages::batches` module:

```rust
use anthropic::types::messages::batches::{BatchCreateRequest, BatchCreateRequestParams};

let params = BatchCreateRequestParams::builder()
    .model("claude-opus-5-6")
    .messages([MessageParam::user("Summarize Hamlet")])
    .max_tokens(16000)
    .build();
```

If the pull request passes a `MessageCreateParams` value to `.params(...)` on `BatchCreateRequest::builder()`, ask the author to build a `BatchCreateRequestParams` there.